# Troubleshooting: Claude Code loads the wrong instruction files

## Instructions from another team show up in a monorepo

Ancestor CLAUDE.md files, meaning those in directories above your work, can carry instructions that are irrelevant to you. List them in the `claudeMdExcludes` setting, which skips specific CLAUDE.md files by path or glob pattern.

## An exclusion pattern matches nothing

Claude Code compares each `claudeMdExcludes` pattern, in glob syntax, with the file's absolute path. Write out the full path, or begin the pattern with `**/` as in `**/monorepo/CLAUDE.md`.

## A file is excluded, but your own settings don't list it

The setting is accepted at the user, project, local, and managed policy layers, and the arrays from those layers merge. Check the other layers for a pattern that matches the missing file.

## The organization's instructions won't go away

That is intended. A managed CLAUDE.md, the file an organization deploys centrally to a machine, is beyond the reach of `claudeMdExcludes`.

## A session lacks the organization's instructions

When a session starts with CLAUDE.md loading turned off entirely, the managed content doesn't load either. Administrators should treat the file as guidance and enforce rules through managed settings such as `permissions.deny`.

## `AGENTS.md` is ignored

`AGENTS.md` is an instruction file for coding agents, and Claude Code v2.1.277 or later can read it directly. Look for a `CLAUDE.md` or `CLAUDE.local.md` in the working directory or above it. By default, either one makes Claude read only the `CLAUDE.md` files, and `AGENTS.md` is read when neither exists there. A `CLAUDE.md` that imports `AGENTS.md` brings its content in through the import.